Dense, semicolon-heavy final reports from Claude Fable 5.2 can be eased with a system prompt change. In Anthropic's tests on agentic tasks, one passage lowered both density and semicolon count, and on workflow automation tasks it shortened sentences as well. Tailor it to the people reading and to the product, and consider adding guidance on report length or on details the model should include if your use case needs that. The passage, which asks for plain and self-contained messages, is called "Communicating clearly."